# Support reply: "Debug logging is on, but my Java tool's stack trace is missing"

Hello,

You reported that your inventory lookup tool fails inside the Java SDK's tool runner (beta), the helper that runs tools for Claude and handles the request/response cycle. You set `ANTHROPIC_LOG` and still can't find the stack trace. That is expected behavior.

When your tool throws, the runner catches the exception and, by default, hands it to Claude as a tool result with `is_error: true`. Claude receives the exception's message and can respond to it. The full stack trace isn't included in that result. The Python SDK differs slightly, because it sends the exception type along with the message.

Your environment variable is working. Java reads it, as do Python and TypeScript:

```bash
export ANTHROPIC_LOG=info
# more verbose
export ANTHROPIC_LOG=debug
```

It turns on the SDK's logging, which includes request and response detail. It doesn't make the Java SDK log a failed tool. Python is the only SDK that does so: it writes the whole exception, stack trace included, through the standard `logging` module when a tool raises an unhandled exception. In Java, catch the exception inside the tool function, log it there, and then return or rethrow.

You also asked about two planned ports.

- **Go:** Log inside the tool there as well. Setting `ANTHROPIC_LOG` will do nothing, since the Go SDK doesn't read it. The same holds for Ruby, C#, and PHP.
- **Rust:** The Rust SDK has no tool runner. That service will need the manual loop, in which your code handles tool calls, tool results, and conversation management.

Regards,
Developer support